**Format of fallback credit token errors**

Token errors in fallback credit, the Claude beta `fallback-credit-2026-07-01` for redeeming a refusal's token on a retry, share one format. Each message opens with `fallback_credit_token:`, as in this example:

```text
fallback_credit_token: has expired; retry without it
```

The status is 400 with type `invalid_request_error` unless a particular error is documented differently. A 400 that lacks the prefix has nothing to do with the token check: it is the fallback model's own validation.